**Briefing: platform code and middleware in the Anthropic SDK for Ruby**

*Audience.* Contributors whose pull request to anthropics/anthropic-sdk-ruby adds middleware or behavior for a single platform.

*Where the rules live.* Both middleware rules sit in the part of REVIEW.md titled "This repository's own rules", which holds the rules for reviewing the repository's hand-written code. The remainder of REVIEW.md comes from the generator, and anyone who wants a change there makes it in the generator.

*The shape of a middleware.* REVIEW.md states: "A middleware is an object with `#call(req, nxt)`". A design built from separate request and response hooks is reported as Important. This holds for a middleware itself and for a middleware API offered to users.

*The place for platform-specific work.* Three kinds of work are named: request rewriting, signing and response decoding. When any of them is done for one platform, it is expected to run from that client's `provider_middleware`. If it does not run from there, the reviewer reports it as Important.

*General rules that the same pull request meets.* Two items from the generated part of REVIEW.md bear on new features of this kind. If the pull request introduces a public name, parameter or option, such as a user-facing middleware setting, the PR description has to list it, or the omission is an Important finding. A reviewer also looks at the state in which the PR's feature is switched off, since a behavior change that still applies in that state is reported at the same level.